After moving a patent-search assistant from Claude Opus 5 to a newer Opus release, its developer revisits the backup plan for declined requests. On Claude Opus 5 there was just one choice, and he hopes the upgrade gives him more.

It does. Claude Platform sets permitted fallback models per requested model, and an entry in `fallbacks` or a retry that redeems fallback credit must name one of them. Claude Opus 5 permits only `claude-opus-4-8`. Claude Opus 5.5 permits two models, `claude-opus-5` and `claude-opus-4-8`. Claude Opus 5.6 permits three: `claude-opus-5-5`, `claude-opus-5` and `claude-opus-4-8`.

If the assistant now requests Claude Opus 5.6, he can list any of those three, provided he has access to them. No Sonnet, Fable or Haiku model is permitted for these Opus versions, although a retry of his own with no credit token can go to any model.